`/fast` changes fast mode in Claude Code. Sent while Claude is working, it runs immediately rather than waiting in the queue. The speed changes by your next turn, and it can change sooner when you're turning fast mode off. Turning fast mode on may also switch your model; when it does, Claude Code uses the new model from its next request in the turn that's already running.